# Design note: how Claude Code handles credentials in marketplace entries

The Claude Code setting `extraKnownMarketplaces` registers plugin marketplaces by name, and some of them need authenticated requests. Credentials can be attached in two places, each with its own rules.

## On a `url` source

A `url` source points directly at a `marketplace.json` file. It accepts two optional fields for authenticated access. `headers` lists header values in the settings file. `headersHelper` names a command whose output supplies headers that are too short-lived to list there. On a `url` source, `headersHelper` requires Claude Code v2.1.238 or later.

## On an inline plugin with an `archive` source

An inline marketplace is one declared in the settings file through a `settings` source. When one of its plugins has an `archive` source, the download can be authenticated by putting `headers` (fixed values) or `headersHelper` (a command printing short-lived values) on that plugin's entry. In this position both fields require v2.1.238 or later. The location of the entry matters too: from project, local or `--add-dir` settings, request-routing and client-identity headers such as `Host` are removed from the set you supply.

## Why same-name entries do not merge

Several settings files can define a marketplace under one name. Claude Code resolves the conflict by using the entry from the highest-precedence file in full, with nothing inherited from the lower-precedence one. The effect is that a redefinition can't join the `source.headers` credential from one file to a URL controlled by a different file.

This behavior dates from v2.1.228. Earlier versions merged such entries one field at a time, which let a higher-precedence entry pick up fields it never set, another file's `headers` among them.